Before writing a loop that streams from the Claude API in C# and gathers the events into a final `Message`, a developer sets up the `using` directives. Such code works with `MessageCreateParams`, `RawMessageStreamEvent` and `MessageContentAggregator` (the collector of stream events), and in the C# SDK's streaming example it imports three namespaces: `Anthropic`, `Anthropic.Helpers` and `Anthropic.Models.Messages`.

```csharp
using Anthropic;
using Anthropic.Helpers;
using Anthropic.Models.Messages;
```